The page at claude.ai/upgrade shows current pricing for the Claude Pro plan in a person's region, and the mobile app store is the other place to check. Looking there matters because monthly Pro pricing varies by region. Price and plans are also subject to change at Anthropic's discretion.